After `DELETE /v1/organizations/rbac_groups/{rbac_group_id}/members/{user_id}` succeeds on the Claude API, the response body carries three values: a string `rbac_group_id`, a string `user_id`, and a `type` naming the kind of object that was deleted. Together they form the `DeletedRBACGroupMember` object, the return value of Remove RBAC Group Member. This call, which removes a User from an RBAC Group, is open to Claude Enterprise organizations alone, and groups with source type `"scim"` (provisioned by an identity provider) cannot be modified with it.